Bringing SonarQube's code quality and security checks into the loop where Claude writes code involves several pieces. Secrets scanning, slash commands, hooks and skills are four of them; an MCP Server and the SonarQube CLI, a command-line tool, make up the other two. SonarSource packages all six together as the SonarQube plugin in the Claude plugin marketplace.